During tech rehearsal, a theater's lighting-cue assistant needs three adjustments deep into one Claude conversation: a new rule from the director, harder thinking for the finale, and access to a fog-machine tool. The current code rebuilds the system prompt, `effort` and `tools`, which throws away the cached prefix.

The Claude API offers a form of each change that travels inside `messages`:

- **New instruction:** a mid-conversation system message replaces the system prompt edit and keeps the prompt cache.
- **Different effort:** per-message effort, in beta, replaces the top-level `effort` change and keeps the cache.
- **Extra tool:** the add, remove, or turn off tools feature, also in beta, adds the tool in a message.

Before depending on mid-conversation system messages or per-message effort, the developer must check that the chosen model supports each. On models that run the prefix check, editing the system prompt or `tools` can also return a 400 error.